A hotel concierge bot on `claude-opus-5-6` writes a note into the history the moment the spa updates its hours. Often that is just after Claude's plain text reply, so the guest's next question lands behind the note, and the request fails with a 400.

The note is a mid-conversation system message, a `role: "system"` entry in `messages`. When it carries content, the Claude Messages API checks both neighbors. Before it must come a `user` turn, or an `assistant` turn that ends in a server tool result. After it must come an `assistant` turn or the end of the array. The bot's order breaks both conditions.

Holding the note until the guest writes again fixes it:

```json
[
  { "role": "user", "content": "Is there a spa?" },
  { "role": "assistant", "content": "Yes, on the second floor." },
  { "role": "user", "content": "Can I book tonight?" },
  { "role": "system", "content": "The spa now closes at 8 p.m." }
]
```